A freelance consultant has a working Slack agent for a client and now wants to add a place to keep a credential and a second agent. She expects to click through settings and paste IDs around by hand.

In the Slack × Claude Managed Agents quickstart (anthropics/claude-quickstarts), each new resource is one more file. It can be `memory_stores/<name>.yaml`, `vaults/<name>.yaml` or another `agents/<name>.md`. The `ant` CLI creates it:

```bash
ant apply --yes agents environments memory_stores vaults
```

The command should name whichever of those directories exist, so a project without memory stores leaves `memory_stores` off. `ant apply` creates the resource and records its ID in `claude-lock.json`. The consultant then reads that ID in `src/resources.ts`, the same way the agent's ID is already read there.